On Claude Fable 5.1, parallel tool use (multiple tool calls in a single response) may occur less often than on earlier models. The difference is most noticeable in long agent loops where the next reads are only implied. Custom coding agents, bash and text editor harnesses, and computer use are the typical cases. Standard function calling is not affected. To counter the drop, add an instruction telling Claude Fable 5.1 to batch independent tool calls in agent loops.